# User identity in Office agents telemetry

Office agents, Claude's add-in for Excel, Word, PowerPoint and Outlook, can send audit telemetry to an organization's own OpenTelemetry collector. The telemetry consists of spans, which are timestamped records of each user turn and the work done inside it. Custom collectors are available to Claude Enterprise organizations and to direct provider deployments on Amazon Bedrock, Google Vertex AI or a gateway.

The two modes differ in whether a span names a person. With Claude.ai sign-in, an administrator filters spans by `user.email` or `user.account_uuid`. A direct provider deployment authenticates against the organization's own model provider, so the add-in has no Claude.ai user identity and its spans carry neither attribute.

Attribution in direct provider mode therefore draws on two data sets. Inside the traces, `session.id` isolates a session and `document.url` identifies the file. Outside them, the organization's identity provider logs are correlated with that session to establish who the user was.

| Stage | Claude.ai deployment | Direct provider deployment |
| --- | --- | --- |
| Finding the user | `user.email` or `user.account_uuid` on spans | Correlation with identity provider logs |
| Rebuilding the turns | `agent.query` spans in timestamp order | Identical |

After attribution, the modes converge. Each `agent.query` span is one user turn, and sorting these spans by timestamp gives the sequence. The audit trail comes from `user.message` (the prompt), `tool.input` (what was attempted), `tool.output` (the result) and `tool.accept_decision` (how permission was decided).

Both modes end with a complete, ordered transcript of the interaction. Assistant response text is not included in the emitted span data, so the transcript is built from prompts and tool activity.